Moderate is the comparative latency rating of both Claude Fable 5.2 and Claude Opus 5.6. Two models rank quicker: Claude Sonnet 5.6 is rated Fast at $2 input / $10 output per million tokens, and Claude Haiku 5.5 is rated Fastest, from $0.10 / $0.50. The ratings compare models within the current lineup. Actual latency depends on the prompt's length, the output's length, and the thinking effort.